The Sessions area of the Console is where the work of the Claude Cookbook's Slack data analyst bot can be inspected. That bot is a Python app that passes questions and CSV files from Slack to a Claude Managed Agents data analyst agent. Each mention of the bot creates a Managed Agents session, and opening that session in the Console shows its full trace.